Say you save a workspace at 14:00, send a test request, and the first new object lands in your bucket at 14:06. With Enterprise Frontier Safeguards (EFS, beta) on Claude Models on Google Cloud (Anthropic managed), the workspace stays on test requests alone until 14:16, and your traffic stays on the workspaces you already had. The count is 10 minutes from that arrival, not from the save. This assumes that no other workspace feeds the bucket; otherwise, ask your Anthropic account team first. The object that counts appears in your organization's folder, under `safeguards-data/slab/`.